The **Connect workload** wizard in the Claude Console sets up the Anthropic side of Workload Identity Federation for an Okta workload. Open the Workload identity page at `platform.claude.com/keys/workload-identity`, click **Connect workload**, and select **Custom OIDC**. The wizard walks through registering the issuer, creating a service account and creating a federation rule. The same values can be sent to the Admin API instead.